**Q: We're leaving Claude Enterprise for Claude Desktop on our own cloud provider. Will Claude's memory of me carry over when I import my chats?**

No, you move memory by hand. In claude.ai, ask Claude to write out your memories and copy the text. Then paste what you want to keep into Claude Desktop on 3P, the setup where the desktop app runs inference through a third-party provider. There are two places to put it:

- **Global instructions:** go to Settings > Cowork and click "Edit" next to Global instructions. This text is included in every session.
- **Project instructions:** add the text to a project's instructions, where it applies to every session in that project.

Each user does this for their own memory.